Personalized discovery of music, podcasts and audiobooks inside a Claude conversation is the job of a plugin in the Claude marketplace on claude.com. A person chatting with Claude can get recommendations suited to their own taste across all three kinds of audio. That plugin is Spotify, whose marketplace tagline reads "Music and podcast recommendations, just for you."